**Refactoring log: making a contract Q&A function testable**

The starting point was a Rust function that created its own client and asked `claude-opus-5-6` about a PDF through Anthropic's beta Rust SDK. Three changes followed.

**Change 1: accept the client as an argument.** With `use anthropic::Client;` and `use anthropic::types::messages::{MessageCreateParams, MessageParam};` at the top, the body now works with whichever `client` the caller passes in:

```rust
let params = MessageCreateParams::new(
    "claude-opus-5-6",
    [MessageParam::user([
        DocumentBlockParam::from_pdf_bytes(pdf).into(),
        ContentBlockParam::text("When does this contract end?"),
    ])],
    16000, // max_tokens
);
let message = client.messages().create(&params).await?;
println!("{}", message.text());
```

**Change 2: delete the hand-written encoder.** `DocumentBlockParam::from_pdf_bytes` expects the file's bytes as read, and the SDK does the base64 step.

**Change 3: support a follow-up question.** The earlier reply and the new question are appended to the same params:

```rust
let params = params
    .add_message(message)
    .add_message(MessageParam::user("Does it renew automatically?"));
```

A check now precedes this line, because an empty reply, a refused reply or one cut off in a tool call should never be appended.

**Testing.** The SDK includes a mock, enabled as a development dependency:

```bash
cargo add --dev anthropic --features test-util
```

```rust
let api = anthropic::transport::mock::MockHttpClient::new();
api.push_message(Message::mock("Hi"));
let client = api.client();
```

The first line creates the mock, the second queues the reply that it will return, and the third produces the client that the test hands to the function. Change 1 is what made this substitution possible.